**Shortened session length**

**Shortened session length** is a claude.ai setting under **Security** in **Organization settings > Organization and access**. It shortens an organization's session length for sign-ins, which also limits the Claude Code sign-in that Claude Desktop can make on a remote machine for SSH sessions. It has two limits. The sign-in of Claude Desktop's **Code** tab isn't shortened by it. It also caps new sign-ins only, so a sign-in already made may keep its full length; to end that one, sign the member out.